Memory in Claude Desktop on 3P, the desktop app running on a third-party inference provider, is stored on the user's device. Two related features aren't available in Chat: chat-history search and nightly summaries. Admins moving people from Claude Enterprise should tell them that, in Chat, Claude won't search their past chats.